**Q: How do I register an OpenTelemetry collector for my organization with the Claude API? Which endpoint?**

Send a POST request with a JSON body to `https://api.anthropic.com/v1/organizations/telemetry_destinations`. The operation is called Create a Telemetry Destination. A telemetry destination is an OTLP/HTTP endpoint plus its settings: the request headers sent with every delivery, what the exported spans contain, and which workspaces it covers. The destination belongs to the organization, and a workspace's spans go to every enabled destination that covers that workspace.

The new destination starts in state `enabled`. An organization can have at most 10 destinations, and disabled ones count toward that limit. That URL is for the Claude API directly; Claude Platform on AWS and Google Cloud (Anthropic managed) use their own hosts.